A developer syncs Confluence pages with an internal catalog and needs to remember, per page, the catalog record it belongs to. She doesn't want to write that data into the page's text.

Content properties fit this need. The confluence-api skill in Anthropic's claude-tag-plugins repository describes them as arbitrary JSON attached to pages, blog posts, comments, attachments and spaces. For a page, `GET /api/v2/pages/{id}/properties` lists them, and a POST to the same path creates one from a key and any JSON value:

```
POST /api/v2/pages/{id}/properties
{"key","value":<any JSON>}
```

A single property is read, updated or deleted with `GET`, `PUT` or `DELETE` at `/api/v2/pages/{id}/properties/{propId}`. When the catalog record changes and she updates the stored value, the `PUT` requires `version.number`.